**Questions and answers: finding features in the Zoom Video SDK for Web**

*How does an app get hold of a feature object?*
It navigates to it. "Singleton Hierarchy: Navigation Guide", part of the video-sdk web skill in the Zoom plugin for Claude (`partner-built/zoom-plugin` in anthropics/knowledge-work-plugins), says that the SDK uses a service locator pattern. Objects form a tree rooted at the `ZoomVideo` module, and developers traverse to them instead of constructing them.

*What is the path for media tasks?*
Call `client.getMediaStream()`, where `client` is the `VideoClient`, and use the returned `stream`. The camera starts with `stream.startVideo()`, audio is muted with `stream.muteAudio()`, video is attached with `stream.attachVideo(userId, quality)`, and screen sharing begins with `stream.startShareScreen(canvas)`.

*Are chat and recording on the stream too?*
No. A chat message goes through `client.getChatClient()` and then `chatClient.send(message)`. Recording goes through `client.getRecordingClient()` and then `recordingClient.startCloudRecording()`.

*Where are transcription and captions?*
They sit on the object returned by `client.getLiveTranscriptionClient()`. Its methods are `startLiveTranscription()`, `stopLiveTranscription()`, `enableReceivingCaption(enable)` and `setSpokenLanguage(language)`.

*Which object starts a live stream?*
The one from `client.getLiveStreamClient()`, whose `startLiveStream(url, key)` takes two arguments and whose `stopLiveStream()` takes none.

*How are subsessions managed?*
`client.getSubsessionClient()` returns a `SubsessionClient`. It has `createSubsessions(names)`, `openSubsessions(rooms)` and `closeAllSubsessions()`, along with `broadcast(message)` and `getSubsessionList()`.